After shutting down the test machine where her gardening-advice agent ran its commands, a developer is surprised that last month's conversations still exist. She had expected that running tools on her own hardware meant nothing would be kept once the machine was gone.

With Claude Managed Agents self-hosted sandboxes (beta), only tool execution moves to your infrastructure, and Anthropic keeps running the agent. Sessions are stateful resources, so their transcripts persist until you delete them. To clear out the old test conversations, she has to delete them.

The feature's data handling status reflects this. Self-hosted sandboxes are not eligible for zero data retention (ZDR), except for self-hosted Managed Agents under Legacy ZDR. Self-hosted Claude Managed Agents is the option that runs the whole service on your own infrastructure, not only the sandboxes.